Terraform 1.11 or newer is what a project should run alongside the Anthropic Terraform provider (`anthropics/anthropic`), which is in beta. The requirement comes from write-only secrets, which need that release or a later one. A second setup rule concerns the repository: the file `.terraform.lock.hcl` should be committed to version control with the rest of the configuration.